The Claude API skill bundled with Claude Code includes a subcommand that adds user profiles, the per-customer records for request attribution, to your code so you don't write it by hand. With your organization and credentials ready, run `claude update`, open Claude Code in the repository that builds your requests, and enter:

```text
/claude-api user-profiles
```

Edits happen only after you approve its plan, and it asks before sending API requests to test the changes. Have an engineer review the resulting code.